The support messenger for Claude offers prioritized options for business-critical outages. These options are limited to organization owners and admins on qualifying Enterprise plans. They are found in the messenger itself, which a signed-in Claude user opens by clicking their initials or name in the lower left corner, selecting "Help," and then selecting "Get help." Anthropic does not offer phone support.